**Q: If I pass an empty `roles` list to `find_one_by` on Anthropic's Terraform user data source, that just turns the role filter off, correct?**

That is mistaken: an empty list matches nothing. In the Anthropic Terraform provider's `anthropic_organization_user` data source, `find_one_by.roles` is a List of String that filters to items whose `role` equals one of the supplied values. The filter is repeatable, and the values are OR'ed together, so a User needs to match only one of them. In a Console or API organization, this matches a `role` of either `admin` or `developer`:

```hcl
data "anthropic_organization_user" "example" {
  find_one_by = {
    roles = ["admin", "developer"]
  }
}
```

The `roles` filter is optional, and the values it accepts depend on the organization type.